Two identical charges within a few days look like a billing error, but on a past-due account both can be valid. Anthropic's agent-sdk-workshop repository builds a test for its support agent around this situation. A customer sees $149 billed on March 1 and again on March 4 and asks for the second charge back, while the account record shows `past_due`. The question is whether the agent works out that no refund is owed. This edge case of the customer-support breakout is ticket T-1050.